**Q: I remember `org:billing_attribution` being the billing scope for Claude OAuth apps. Is that still what should be on?**

That scope is deprecated. For Linked billing (beta), a correctly configured app shows `billing:attribution` turned on under **Billing** on its **Permissions** tab in the Claude Console. A new app gets it when **Bill and link to organizations** is selected at creation. Your app's **Permissions** tab may still list `org:billing_attribution` as well. Be careful with cleanup there: removing the deprecated scope can't be undone, so it isn't something to switch off as an experiment.